**Routing a cloud client through the office proxy**

Oluwaseun's Ruby service reaches Claude through one of the SDK's cloud clients. All outbound traffic from his servers passes through a proxy, and he also wants a setting for streams that go idle. On the version he has pinned, 2.22.0, he has been working around both outside the client.

An upgrade lets him configure the client itself. Version 2.23.0 of the Anthropic Ruby SDK (2026-12-18) made cloud clients accept three options:

```
proxy
stream_idle_timeout
webhook_key
```

Oluwaseun moves to 2.23.0 or later, passes `proxy` for his network route and `stream_idle_timeout` for idle streams, and retires the workarounds. The third option, `webhook_key`, is there for the day his service handles webhooks. All three reached cloud clients in that one release.